On a machine whose Claude for Office chat history matters, clearing a sideloaded manifest by ID is safe. The WebView keeps history, skills, MCP registrations and memory under the add-in's serving origin rather than its ID. For macOS, manifests sit in `Data/Documents/wef` while that user data is in `Data/Library/WebKit/WebsiteData`; for Windows, the clearing script changes only `HKCU` and writes nothing to disk. This is why the `debug` command of the claude-for-msft-365-install plugin says neither `clear-addin-cache` script can reach user data.